**Showing how full the context window is**

A progress bar for context usage in the Claude Code status line needs no token arithmetic, because Claude Code calculates the percentage before running your script. Read `context_window.used_percentage` from the JSON on stdin for the share consumed, or `context_window.remaining_percentage` for what is left, which is that value subtracted from 100. To print the window's capacity in tokens next to the bar, use `context_window.context_window_size`.

```json
{
  "context_window": { "used_percentage": 8, "remaining_percentage": 92 }
}
```